Kwame, a network engineer at a university, is told that Claude Code sessions sometimes take a while to get a machine. He needs to know whether calls to Anthropic are failing, and whether the cause is connectivity, rate limits, or server errors.

Two Prometheus counters on the orchestrator of a Claude Code self-hosted environment help. The feature is in public beta on Team and Enterprise plans, and the orchestrator is the process that starts runners as sessions queue.

`claude_code_self_hosted_orchestrator_poll_errors_total{error_kind}` counts cumulative PollSpawnHints failures by `transport`, `timeout`, `5xx`, `429`, or `4xx`. All five series exist from process start, and the alert to set is:

```
rate(claude_code_self_hosted_orchestrator_poll_errors_total[5m]) > 0
```

`claude_code_self_hosted_orchestrator_nack_errors_total{error_kind}` counts spawn failures that the orchestrator couldn't report to Anthropic, labeled by why the report failed, with the same five kinds. It requires Claude Code v2.1.348 or later.